Claude Fable 5.1 and Claude Mythos 5.1 came with a lower price for cache reads, which are tokens read back from the cache. Anthropic's changelog says cache reads drop to $0.25 per million tokens. The figure belongs to these two models, since cache read prices differ by model. Their $10 / $50 per million token pricing stayed the same as on Claude Fable 5.